**Q: What will Claude ask me before a bar-prep-questions session starts?**

The first step of a session in the bar-prep-questions skill, from the law-student plugin in Anthropic's claude-for-legal repository, is confirmation. Claude is told to confirm the subject, the number of questions, and whether the format is MBE (multiple choice), essay or mixed.

One more question is conditional. If your jurisdiction has a state-specific component and the subject is one where rules diverge, which the skill lists as Evidence, PR (professional responsibility), Civ Pro and Criminal, Claude also asks whether to run the session on the UBE/majority rule, the state-specific rule, or a mix. Both conditions must hold for that question to come up.